Five credentials need to be in hand before building the example Zoom chatbot: a Client ID, a Client Secret, an Account ID, a Secret Token, and a Bot JID (the address-style identifier of the bot). They go into a `.env` file, and the environment setup has to be finished as well. These conditions form the Prerequisites list of "Chatbot Setup - Complete Working Example," a guide in the team-chat skill of the partner-built Zoom plugin for Claude, found in anthropics/knowledge-work-plugins.